Base currency, country and financial year end shape a month-end close, because they are used for how amounts are written, for the close's thresholds and for whether `/tax-prep` is offered. If the business context lacks them, Claude is told to read them from Xero a single time, as the close begins. If the context already holds them, that read is not called for. This instruction comes from the Xero reconciliation reference in month-end-prep, one of the skills in Anthropic's Small Business plugin.